Higher effort levels in Claude Code reason more deeply and spend more tokens. To put a ceiling on the level a session can use without removing the levels beneath it, Claude Code v2.1.267 and later offer the `maxEffortLevel` setting:

```json
{
  "maxEffortLevel": "high"
}
```

The ceiling can be `"low"`, `"medium"`, `"high"` or `"xhigh"`. A fifth accepted value, `"max"`, means there is no ceiling, and leaving the key out, its default state, has that result too.